**Changing MCP servers at runtime (Python Agent SDK 0.1.46)**

Runtime management of Model Context Protocol (MCP) servers came to the Claude Agent SDK for Python in version 0.1.46. Adding a server at runtime was handled by `add_mcp_server()`, and taking one away was handled by `remove_mcp_server()`. For server status, that release supplied a typed definition under the name `McpServerStatus`.